**`web_search_20250305` and a paused turn in Python**

`web_search_20250305` is the `type` of the web search server tool used below with `claude-opus-5-6`. If the Claude Messages API's server-side loop reaches its iteration limit, the response stops with `pause_turn`, and this Anthropic Python SDK code continues it. It sends no container ID and assumes that Resumable Messages (beta) is not enabled.

```python
if response.stop_reason == "pause_turn":
    messages = [
        {"role": "user", "content": "Search for latest AI news"},
        {"role": "assistant", "content": response.content},
    ]
    continuation = client.messages.create(
        model="claude-opus-5-6",
        max_tokens=4096,
        messages=messages,
        tools=[{"type": "web_search_20250305", "name": "web_search"}],
    )
```